**Is there a dedicated "advisor started" event in Claude Managed Agents? I can't find one to subscribe to.**

The start of an advisor consultation comes through a shared event type. It appears as `session.thread_created`, and the thread name `anthropic.advisor` is what identifies it. Check that name in your handler.

The check matters because `session.thread_created` also fires when a multiagent session spawns a subagent thread, so the event type alone cannot separate the two. The `workflow_run_id` field won't separate them either: it is `null` on advisor threads and on spawned subagent threads alike. That field holds an id only in the third case, when a workflow run created the thread.